Where can a developer send events to an agent session and stream its responses? The capability exists on the Claude API, on two AWS routes (Amazon Bedrock and Claude Platform on AWS), and on Claude Models on Google Cloud (Anthropic managed). On every one of these platforms the availability level is beta. The feature is the Claude Managed Agents session event stream, and the beta header that goes with it is `managed-agents-2026-04-01`.